**Glossary: the four stop reasons of an idle Claude Managed Agents session**

A client drives a Claude Managed Agents session by reading its event stream over server-sent events (SSE). The entries below define the terms that decide whether the client keeps reading.

**`session.status_idle`.** This event says the agent is not working at the moment. It does not prove the session is finished, because idles also happen in passing: between parallel tool executions, while a `user.tool_confirmation` is awaited, or while a `user.custom_tool_result` is awaited. The event's `stop_reason.type` field tells the cases apart.

**`end_turn`.** The agent completed normally, and the client leaves the stream loop.

**`retries_exhausted`.** The session failed, and the failure is terminal. The client stops reading the stream and then calls `sessions.retrieve()` (in the TypeScript SDK, `client.beta.sessions.retrieve(session.id)`) to see the error state.

**`budget_reached`.** The session hit its spend cap and paused. This reason is not terminal, but no event sent to the session can resume it. The way forward is to change the session's `budget`, typically by raising it, or to remove it. A client that intends neither breaks out of the loop and counts the session as done.

**`requires_action`.** The agent is waiting for an event from the client, such as a tool confirmation or a custom tool result. The client sends it and keeps reading. Self-hosted sandboxes have one exception: when nothing is pending to answer, this idle means the worker failed the work item it had claimed.

**`session.status_terminated`.** This is a separate event type, not a stop reason. A client breaks out of the loop whenever it arrives.